**I'm new to Pathmode and still finding my way around. Apart from the intent tools, what does it have for things like context, prompts or the workspace?**

Pathmode, the Claude marketplace plugin that connects AI agents to a product team's Intent Layer, lists five tools in that area. Two have context in their names, `export_context` and `sync_context`. One concerns prompts, `get_agent_prompt`. The remaining two are `get_workspace` and `get_constitution`.

```
export_context
sync_context
get_agent_prompt
get_workspace
get_constitution
```

The marketplace page gives these tools by name only. Separately, it says that agents using Pathmode get strategic context, implementation prompts and workspace strategy context.